**Two plugin messages in Claude Science setup**

"Some plugins couldn't be added" and "A plugin can't currently be added here" are messages Claude may display while you add the plugins for Claude Science, which is in beta. Each one has its own response. For "Some plugins couldn't be added", go to claude.ai/science to check which plugins are on. For "A plugin can't currently be added here", open Claude on your computer.